Fatima manages inventory for a chain of hardware stores. She profiled her stock table and got back a list of warnings, one of them about the number of zeros in a quantity column. She wonders whether the whole table is broken or whether she can ignore the list.

Neither conclusion follows. Her profile came from `/explore-data`, a skill in Anthropic's Data Analyst plugin, and the skill describes its data quality flags as heuristic, meaning rules of thumb: "not every flag is a real problem, but each is worth a quick look."

The skill lists 0 among possible placeholder values, along with -1, 999999, "N/A" and "TBD". In Fatima's table, a zero might be a placeholder, or it might mean that an item is out of stock. She goes through the flags one at a time, checks each briefly, and decides which ones point to real problems.